**"A sensible default format" as a template lead-in**

"A sensible default format" is the phrase that introduces a flexible template in an Agent Skill on Claude Platform. It fits output where adaptation is useful, and it invites Claude to use judgment:

````markdown
## Report structure

Here is a sensible default format, but use your best judgment based on the analysis:

```markdown
# [Analysis Title]

## Executive summary
[Overview]

## Key findings
[Adapt sections based on what you discover]

## Recommendations
[Tailor to the specific context]
```

Adjust sections as needed for the specific analysis type.
````